A git plugin marketplace in Claude Desktop on 3P is a repository with a `marketplace.json` catalog of plugins. To roll out an update, push the change to the branch or move the tag. A pinned marketplace, one whose `ref` is a full commit SHA, needs a further step: set `ref` to the new commit SHA and deploy the configuration so that devices receive the new pin.